**STDIO transport and MCP authorization**

The STDIO transport in the Model Context Protocol (MCP) is treated differently from HTTP-based transports where authorization is concerned. Under specification version 2026-07-28, implementations that use STDIO SHOULD NOT follow the MCP authorization specification, which defines an OAuth-based flow for HTTP-based transports. What they do instead is retrieve their credentials from the environment.